**Q: With `AskUserQuestion`, I assumed it's one question per call and that an "Other" choice has to be added by hand. Correct?**

Neither holds. One `AskUserQuestion` call can batch up to four related questions, each with two to four options. The tool appends a free-text "Other" option automatically, so no such option should be added manually.

The `/claude-api build-eval` workflow in the `claude-api` skill uses the tool this way when it needs decisions while building an eval for a Claude app, such as grader type or where inputs come from. Its recommendation is listed first and labelled "(Recommended)".

One exception applies: `AskUserQuestion` may be unavailable in headless runs. In that case the workflow falls back to asking one short question at a time.